Multi-tab functionality lets Claude in Chrome manage several browser tabs simultaneously. Claude has a designated tab group, and you drag tabs into that group to let Claude view and interact with all of them at once. This removes the need to switch manually between tabs in order to compile information. Claude in Chrome is the Google Chrome extension offered on paid Claude plans.